Plugin attribution exists on just three Claude surfaces: Cowork, Claude Code, and Chat and Cowork unified (Cowork's features inside claude.ai chat). That is why the Claude Enterprise analytics endpoint `/plugins` reports only the products `cowork`, `claude_code` and `chat_cowork_unified`. Artifacts are created on those three surfaces and also in chat, so the `/artifacts` endpoint reports `chat` alongside `claude_code`, `cowork` and `chat_cowork_unified`. A report broken out by product will find no `chat` rows on `/plugins` and no `office_agent` rows on either endpoint.